On Windows, `Claude Code can't read the keyboard here` is printed to stderr when `claude` runs without `-p` and stdin isn't a terminal. Claude Code then exits with code 1, and the interface never starts. The message explains that on Windows it can't fall back to the console for input yet. To work interactively, run `claude` directly in Windows Terminal, PowerShell, or Command Prompt, with no pipe or redirect on its input. This behavior applies from v2.1.287.